**I heard Anthropic only claims Claude is the best agent model for coding. Is that the extent of it?**

No, the claim is broader than coding. Anthropic's AI agents solutions page labels Claude the "Leading model for AI agents" and says that Claude "is more advanced than other AI agents in AI agent scenarios from customer support to coding." Coding is one end of the range that Anthropic names, and customer support is the other. The statement is Anthropic's own positioning of Claude against other AI agents.